In the Java SDK for the Claude API, the tool runner (beta) runs tools on Claude's behalf and handles their failures automatically. Any exception that escapes a tool's function is caught by the runner and becomes a tool result with `is_error: true`. Intercepting that error before it is sent to Claude is not currently supported in Java. A developer who wants control over the error content catches the exception inside the function and returns content of their own.